Dario teaches an evening programming course, and he is preparing a lesson on a Microsoft technology that he has not used for a while. He has three needs: to find the relevant official pages, to read one of them from start to finish, and to see some example code. He would like his AI assistant to help with each.

The Microsoft Learn MCP Server, listed in the Claude marketplace as the Microsoft Learn plugin, covers those three tasks. It is a server that AI clients connect to for information from Microsoft's official documentation. A connected client can search through the documentation, fetch a complete article, and search through code samples. For Dario, the documentation search locates pages on his topic, the fetch retrieves the whole article he picks, and the code sample search looks for examples.